# Troubleshooting: something vanished from Claude Code

Claude Code keeps temporary copies of several things it removes or replaces. All three locations below are subject to `cleanupPeriodDays`, the setting that determines how old session data can get before Claude Code deletes it (30 days by default), so look soon.

**A skill or plugin is gone after a change on claude.ai.**
The claude.ai sync removes skills and plugins in cases such as turning one off on claude.ai or stopping the sync. Recover them from `~/.claude/skills/.trash/` or `~/.claude/plugins/.trash/`. A folder may be deleted ahead of the age cutoff in two situations: it is over 7 days old and has three newer copies, or `.trash/` holds over 1,024 folders.

**You need an earlier version of `~/.claude.json`.**
That file stores app state, account details, UI toggles and personal MCP servers. When Claude Code rewrites it, the earlier version is copied into `~/.claude/backups/`. You will find the five newest copies, along with a copy of any version Claude Code couldn't parse. This is not a permanent archive: after the cutoff, even the last copy that holds your configuration is deleted. You're left with a new copy of the current file if that file parses, holds your configuration and is under 8 MiB.

**An earlier transcript isn't in the session picker.**
Claude Code sometimes sets a session's previous transcript aside instead of overwriting or deleting it. Look under `~/.claude/projects/<project>/` for either name pattern:

```
<session>.orphaned-<timestamp>-<suffix>.jsonl
<session>.jsonl.superseded-<timestamp>
```

The session picker doesn't list these files, so you have to find them in the directory before they age out.